**Keeping a local MCP server from starting extra processes**

Suppose a local MCP server uses up a license every time its program launches. In Claude Desktop on 3P, version 20.12914.0 or later, that becomes a concern once one of its tools first tries to show the user a form. From then on, every task, chat, and Code session using the server gets a separate process. A second process that exits during startup leaves Claude Desktop on the original one, where forms keep failing. To prevent the harm, an administrator marks every form-showing tool as `blocked` in the `toolPolicy` of that `stdio` entry in `managedMcpServers`.